Two questions reach the developer of a running-coach app in the same week. The product manager asks whether the rewritten Claude prompt produces better training advice than the old one. The founder asks how good the brand-new race-day pep talks are, and those have no earlier version.

Each question needs a different number, and so a different grading method. A pairwise comparison has a judge read the input and two candidate outputs and pick the better one. It yields a win rate against a baseline and fits comparative questions such as a migration or v1 vs v2, so it answers the product manager. A model-graded pointwise rubric has a second Claude call score a single output against written criteria. It yields an absolute score per case and works when no baseline exists, so it answers the founder.